The lowest price and Fastest latency rating among four current Claude models go to Claude Haiku 5.5, starting from $0.10 input and $0.50 output per million tokens. Next is Claude Sonnet 5.6, rated Fast at $2 / $10. Two models are rated Moderate: Claude Opus 5.6 at $4 / $20 and Claude Fable 5.2 at $8 / $40. Capacity does not separate them, since each has 1M context and 128K synchronous Messages API output. The ratings are relative, and thinking effort, output length and prompt length affect actual speed.